**I want an audit log: URL requested, text returned, time retrieved. Which fields of a Messages API response give me that for web fetch?**

Each fetch shows up as two linked content blocks:

```json
{
  "type": "server_tool_use",
  "id": "srvtoolu_01234567890abcdef",
  "name": "web_fetch",
  "input": { "url": "https://example.com/article" }
},
{
  "type": "web_fetch_tool_result",
  "tool_use_id": "srvtoolu_01234567890abcdef",
  "content": {
    "type": "web_fetch_result",
    "url": "https://example.com/article",
    "content": {
      "type": "document",
      "source": {
        "type": "text",
        "media_type": "text/plain",
        "data": "Full text content of the article..."
      },
      "title": "Article Title",
      "citations": { "enabled": true }
    },
    "retrieved_at": "2025-08-25T10:30:00Z"
  }
}
```

Take the requested URL from `input.url` in the `server_tool_use` block, then join on IDs: the result's `tool_use_id` repeats the request's `id`. Inside the `web_fetch_result` object, `url` and `retrieved_at` give the fetched address and timestamp, and the page text is in the nested `document` block at `source.data`.